# Decision guide: which Claude Enterprise usage report, and at what detail

**Are you writing a new integration?** Use `GET /v1/organizations/analytics/usage` from the Usage and Cost Analytics API. The Claude API's per-user report, `GET /v1/organizations/analytics/user_usage_report`, is one of the legacy Claude Enterprise usage and cost reports. The choices below apply when you work with it (Claude Enterprise plan, API key with `read:analytics`).

**Do you need every token, or only tokens tied to people?** The per-user report skips usage without a user account, such as Code Review and Claude Tag (Claude in Slack) activity in Slack channels. It shows Claude Tag one-to-one direct messages, as product `claude-tag`, only when the member has connected a Claude account. For all usage by product, request `GET /v1/organizations/analytics/usage_report` with `group_by[]=product`.

**One total per user, or a time series?**

| Goal | Setting | Conditions |
|---|---|---|
| One aggregate for the range | omit `bucket_width` | `starting_at` and `ending_at` are each rounded down to the hour |
| Daily rows | `bucket_width=1d` | `ending_at` required |
| Hourly rows | `bucket_width=1h` | `ending_at` required |
| Per-minute rows | `bucket_width=1m` | `ending_at` required; range of 24 hours at most |

With a bucket width, a user gets one row for each bucket in which they had usage, and every row carries its own `starting_at` and `ending_at`.

**Should a user's total be broken out further?** Add `group_by[]`. It accepts the same dimensions as the bucketed `/usage_report` endpoint: `model`, `product`, `speed`, `context_window`, `inference_geo`, `rbac_group_id`, `slack_channel_id`, `claude_tag_category` and `claude_tag_user_id`. For example, `group_by[]=model` shows how each person's tokens divide across models.